A team that wants to test only against the Activity Feed, the Compliance API's log of who did what and when, can skip provisioning Claude Enterprise. The lighter route has two steps, both starting with an organization admin: turn on the Compliance API, then query the feed with a newly created Admin API key. The place to do this is an eligible standalone Claude Console organization set aside for testing.